**A successful page call with no incident in the pager**

A success response from a page call is not taken as proof that the page worked in Anthropic's On-Call Kit. The pager must also show an incident within a brief team-set window, for which the template suggests 2 minutes. When no incident appears, the page counts as failed and fallback alerting is used, and `paging-log.md` notes both. ONCALL.md, the kit's policy file, calls this paging-ladder state "page unconfirmed".